Lot descriptions for an online antiques auction are due tonight. The developer has checked the role, refreshed the credentials and reread the code, yet a call with `model="claude-opus-5-6"` through Google Cloud is still refused with status 403.

One prerequisite sits at the project level and is tied to the model. On Claude Models on Google Cloud (Google managed), the Claude offering that Google operates in Agent Platform, a request for Claude Opus 5.6 returns a 403 error unless the Google Cloud project meets one of two conditions:

1. Data sharing is turned on for the project.
2. Zero data retention is approved for Claude Opus 5.6.

Either condition is enough. The fix is to get the auction project into one of those states before retrying. The requirement applies to any call to Claude Opus 5.6 on this offering, whether it comes from the Anthropic SDK or from cURL.